### `Sign in again to load this session` in a Claude Code cloud session

`Sign in again to load this session` is a prompt that a Claude Code cloud session can show after you connect your computer to it. It can appear even when the **Require trusted devices** setting is off. Ending the prompts means moving your work to a new cloud session:

1. If the session can push to a repository, sign in and ask Claude to commit and push your work.
2. Start a new cloud session from the pushed branch, and don't connect your computer to it.